**How to write a request for `/architecture`**

The `architecture` skill belongs to the Engineering plugin in Anthropic's GitHub repository anthropics/knowledge-work-plugins. It produces an Architecture Decision Record (ADR), which documents a design decision and its trade-offs, or it evaluates a system design. You call it with `/architecture $ARGUMENTS`, replacing the arguments with what the hint describes as "<decision or system to design>". The skill offers three tips for what to put there.

1. **Give your constraints at the start.** A constraint shapes the answer, according to the skill, so it belongs upfront. The skill's own examples are a deadline, "We need to ship in 2 weeks", and a load target, "Must handle 10K rps".

2. **List the alternatives by name.** Do this even when you already favor one of them. The skill's reasoning is that explicit alternatives produce a more balanced analysis.

3. **Add non-functional requirements.** These are the concerns that sit outside the feature list. The skill names four of them, latency, cost, team expertise and maintenance burden, and says that they matter as much as features.

A request that follows all three tips could look like this:

```
/architecture Should we use Kafka or SQS for our event bus? We need to ship in 2 weeks. Must handle 10K rps. Weigh latency, cost, team expertise and maintenance burden.
```

Here the opening question names both options, the next two sentences state the constraints, and the final sentence raises the non-functional concerns. In a real request, the team's own limits and circumstances replace these sample figures.